Tracy AI Interviewer, Qode's plugin in the Claude marketplace for one-to-one AI video and audio interviews, requires a Tracy AI Interviewer account. Signing in from Claude for the first time creates that account. Its access is limited in scope: it reads and changes only the interviews that belong to the user.